David Horn, who leads AI at Brex, said in Anthropic's case study on the company: "What we've valued about Anthropic is not just their powerful models, but how they've positioned them for enterprise needs." Horn added that when he talks with customers about AI, data privacy is always their first concern, and it has to be addressed before a discussion of capabilities can even begin.